The string `managed-agents-2026-04-01` identifies the beta of Claude Managed Agents, the Claude Platform feature used to build autonomous agents. It is the value of the feature's beta header, written in lowercase with hyphens: the words `managed-agents` come first, and `2026-04-01` follows. The feature's status is beta on the Claude API and on each cloud platform that offers it.

```text
managed-agents-2026-04-01
```